**Four common mistakes with Claude Managed Agents environments and sessions**

An environment is the template for the containers in which an agent's tools run, and a session references it by `environment_id`. These errors come from misreading where a setting lives or when an operation acts.

**Putting the network policy in the wrong `type`.** The config has two fields with that name. `config.type` takes `"cloud"` or `"self_hosted"` and answers where tools run. `config.networking.type` takes a policy such as `"limited"`. The correct nesting looks like this:

```ts
config: {
  type: "cloud",
  networking: { type: "limited" },
}
```

**Expecting `networking` to fence in a self-hosted container.** With `config: {type: "self_hosted"}`, shell commands through `bash`, file operations and code execute in your container, reached via an outbound-polling worker. You control egress there, and the `networking` block is not applied.

**Handling resource errors only during the run.** Resources attached to a session are resolved while the session is being created. A wrong `file_id` or a repository that cannot be reached shows up on the create call, so error handling belongs around that call. A successful create also tells you less than it may seem to: on its own it neither starts work nor provisions the sandbox.

**Archiving as a temporary measure.** `POST /v1/environments/{id}/archive` freezes the environment as read-only for good, and nothing in the API undoes it. Archiving is also not deletion. Deleting is the separate request `DELETE /v1/environments/{id}`, which returns 204.